**We poll the Compliance API Activity Feed by time window, but I want events sooner and I'm tired of refetching the same pages. Is there a better approach?**

Switch to cursor-driven incremental reads, where the client saves a cursor from one response and passes it on the next request. Prefer this pattern to window polling when you want the lowest latency between an activity happening and your pipeline ingesting it, and when you want to avoid re-reading pages that you have already drained. There is one prerequisite: a durable place to persist the cursor between runs. If you have no such store and want stateless workers, window polling remains the better match. The `Activity` objects returned are identical under either pattern.